A machine learning researcher's evaluation job took all night and fanned out many child jobs. He wants a single summary of how the hours divided up, without the parallel work inflating the total.

The last chart of the time chart in Anthropic's claude-tag-oncall plugin, "where the time went", provides it. The buckets (categories such as working, start-up or waiting on infra) form one bar that partitions the window and sums to about 100%. Unaccounted time is drawn rather than hidden. Every segment is labelled with its percentage, and 0% buckets are named in the caption instead of drawn.

Parallel work, such as his fan-out child jobs, is a separate bar underneath and is never added into the main one. The caption lists every bucket's share, and the verdict on whether anything was stuck must be entailed by this breakdown.